A long session in Claude Desktop's Code tab may compact at around 400K tokens, with a notice about it, even though the model has a context window of 1M tokens. Third-party (3P) deployments got this auto-compact behavior in Claude Code with version 18.19841.1 on 2026-12-01. Keeping the full 1M for that model takes one typed command, `/autocompact 1m`.